With an environment ID and key in hand, a solo founder wants a process on her own server that takes agent jobs for an hour and offers both the standard tools and one she wrote.

The self-hosted environment worker in the Anthropic TypeScript SDK (beta) serves managed-agents sessions this way:

```ts
import Anthropic from '@anthropic-ai/sdk';
import { betaAgentToolset20260401 } from '@anthropic-ai/sdk/tools/agent-toolset/node';

const client = new Anthropic();

await client.beta.environments.work
  .worker({
    environmentId: process.env.ANTHROPIC_ENVIRONMENT_ID!,
    environmentKey: process.env.ANTHROPIC_ENVIRONMENT_KEY!,
    workdir: '/workspace',
    tools: (ctx) => [...betaAgentToolset20260401(ctx), myCustomTool],
  })
  .run(AbortSignal.timeout(60 * 60_000));
```

In this code `tools` is a factory, called with the context of each session. It spreads the standard toolset (`bash`, `read`, `write`, `edit`, `glob`, `grep`) and appends her `myCustomTool`. The signal given to `run` is a one-hour timeout. The toolset module is Node-only and executes shell and file operations directly on the host, so she runs the process in a container or other isolation boundary that she controls.